**Advisor nudge: the premature consult risk**

The chief timing hazard of the advisor nudge, a user message reminding an executor model to use Claude's beta advisor tool, is a consult made too soon. Triggered before the executor has read the problem or gathered context, the call can displace one that would have been better timed. Anthropic's tests of a turn-2 nudge illustrate it: 98 percent of nudged Claude Haiku 4.5 attempts called the advisor immediately, and on workloads whose first call normally arrived at turn 7 or later, the nudge correlated with a 3 to 4 percentage-point drop in task performance.